**I remember effort being just low, medium or high. Is that still the full list for Claude Managed Agents?**

The list is longer. Managed Agents names five effort levels: `low`, `medium`, `high`, `xhigh` and `max`. A model may not support all five, and in a per-session `model` override an unsupported level returns a 400 error.

The level goes inside the object form of the agent's `model` field, in either of two spellings. As a string:

```json
{"id": "claude-opus-5-6", "effort": "high"}
```

As an object:

```json
{"id": "claude-opus-5-6", "effort": {"type": "high"}}
```

Both are accepted. The response to an agent create or update echoes `effort` in object form, whichever spelling you sent.